**Q: I figured I'd just ask Claude Cowork to "write up our brand guidelines" from our docs. Isn't that the same thing as making a skill?**

It isn't. Asking for "brand guidelines" gets you a one-time answer. Asking for "a shared skill called /on-brand" gets you a reusable command that people can run again. Naming the output is what makes the difference, so state both that you want a shared skill and what it should be called. With your brand folder selected in Claude Cowork, begin the prompt like this: "Turn the brand docs in this folder into a shared skill called /on-brand." Then add what the skill should enforce and what it should refuse.